Late in a long study session, a chemistry tutoring app stops referring to a lookup it made an hour before. The developer suspects that server-side trimming removed it, but the locally stored history looks complete and offers no clue.

The local copy can't show this, because Claude API context editing (beta header `context-management-2025-06-27`) changes the prompt on the server while the application keeps its unmodified history. The evidence is in the Messages API response. Its `context_management` field holds an `applied_edits` array listing which edits were applied to that request, with statistics on the content and input tokens cleared:

```json
"context_management": {
  "applied_edits": [
    {
      "type": "clear_tool_uses_20250919",
      "cleared_tool_uses": 8,
      "cleared_input_tokens": 50000
    }
  ]
}
```

This entry says tool result clearing removed 8 tool uses, worth 50,000 input tokens. Logging the field on every turn shows when clearing happened.